Applying a Claude Enterprise MCP tunnel upgrade involves one platform-specific point on each side. On Kubernetes, the new release's chart version and digest are used and also recorded, since later changes need them. On Docker Compose, a single host that has to keep serving takes the no-gap way of applying the change. Other installs use the regular procedure for applying a change, and a test tool call follows in all cases.